A help-desk agent gets a ticket from a chemist asking for the web address of the Claude Science desktop app, because she remembers using it in a browser tab.

No such address exists. The Claude Science desktop app is a local application with no public URL, and it's opened from the application itself:

- **Windows:** from the Start menu, in its own window.
- **Linux:** with the `claude-science` command, in a browser tab.
- **macOS:** from Applications or the Dock, in a browser tab, or in its own window once an update has switched it over.

On a remote Linux server, the sign-in link reaches the browser through an SSH tunnel.

The agent also tells her that the app has closed. Standalone access ended December 16, 2026 (January 8, 2027 for Enterprise), and Claude Science is now in Claude.